**`sshHostProgramsPreinstalled` interrupts running work**

`sshHostProgramsPreinstalled`, the Claude Desktop key for SSH hosts with a preinstalled remote server and Claude Code, disrupts running work whenever its value changes. That holds for turning it on and for turning it off. Claude Desktop can also apply the key without being restarted, so the interruption doesn't necessarily wait until a user quits the app. Tell users before the change, and deliver it at a time when nothing is running on the hosts, counting overnight runs as work.